The Hostinger Horizons application architecture was not a whole new build. Anthropic's case study describes it as a hybrid that combines Claude's code generation capabilities with Hostinger's existing infrastructure. In this AI website and app builder, Claude handles prompt interpretation and the code generation of ready-to-launch website components. Hostinger's own platform provides the related services, such as hosting, domains and professional email.